The ip-legal portfolio skill in Anthropic's claude-for-legal repository treats the deadlines it computes as reference only, since its rules reflect publicly available requirements as of its build date. It tells Claude to close every output by directing the user to verify against the relevant registry before filing or paying. Named registries include USPTO TSDR / Patent Center, WIPO Madrid Monitor / Patentscope, EUIPO eSearch and UKIPO online records. The skill reasons that a docketed-but-wrong deadline is worse than an undocketed one because it creates false confidence, and it singles out "No deadline soon" outputs as deserving a second look.